Two engineers at a laundromat-management SaaS disagree in code review. One wrote a wrapper that copies the admin key from the environment into a custom header on every organization-management call; the other insists the header name is wrong.

Both forms are valid. Anthropic's Admin API (`/v1/organizations/*`) accepts an API key in either header:

```
x-api-key: sk-ant-admin...
authorization: Bearer sk-ant-admin...
```

SDK and `ant` CLI releases that send API version `2026-10-21` put the key in `authorization: Bearer`. A Bearer header in captured traffic therefore doesn't prove that an OAuth token is in use, and endpoints that reject API keys, such as service accounts, still reject them.

The wrapper itself can go. The default SDK client and the CLI pick the key up from `ANTHROPIC_API_KEY` on their own, so setting that variable and calling `client.beta.organization` (SDK releases from August 26, 2026 on) is enough.